TELUS appeared as an example in "Eight trends defining how software gets built in 2026," the article on agentic coding trends that Anthropic published on January 21, 2026. Anthropic reported that TELUS teams created over 13,000 custom AI solutions while shipping engineering code 30% faster. The article put the total time saved at over 500,000 hours.